A dashboard charts per-employee activity in Claude from the Compliance API Activity Feed, which records activities along with the actor behind each. Its developer noticed bursts of memory activity credited to individual users and wants to separate automated changes from things people did.

Some of those entries can come from Anthropic's bulk migration off the legacy memory experience. Since September 28, 2026, the Activity Feed records a `system_actor` on memory activities from that migration, and the actor's `service` is `memory-migration`. Previously, such activities carried a `user_actor` for the user who owns the memory.

The dashboard can exclude memory activities whose actor is a `system_actor` with `service` equal to `memory-migration`. The filter has a limit: activities recorded before the change were not relabeled, so older migration entries still show the memory owner's `user_actor` and will pass through it.